**OAuth traffic can go to hosts that aren't on your lists**

Sign-in, registration, and token requests for a plugin's remote MCP server don't have to go to the host that serves the MCP server. In Claude Desktop on 3P (third-party), two things can direct them elsewhere: the plugin's `.mcp.json` file and the OAuth metadata of the server. Those destinations aren't screened by `allowedPluginMcpServers` or `deniedPluginMcpServers`, because both lists look only at the `url` of the server itself.